**How Anthropic may use thumbs up/down feedback**

Thumbs up/down feedback from users of consumer Claude products, such as Free, Pro and Max, may serve four purposes at Anthropic, as permitted under applicable laws:

- analyzing the effectiveness of Anthropic's Services
- conducting research
- studying user behavior
- training Anthropic's AI models

Before any such use, Anthropic de-links the feedback from the user ID, such as an email address.